An agent may finish every slow tool call and send its last reply, yet the record of that conversation remains until you delete it. Claude Managed Agents behaves this way because its sessions are stateful resources. Eligibility for zero data retention (ZDR) is limited to self-hosted Managed Agents under Legacy ZDR. Both the persistence and the ZDR limit hold for sessions created with async tools, the beta feature that lets a conversation continue while tools run.